**A landing page scored, but never opened**

A Claude-powered app writes HTML landing pages, and the eval's grader marks one as passing. The owner cannot say whether that grade is right until the page itself is in front of them. The same holds for input images and PDFs, SVGs, plots and any other file the model wrote. The build-eval workflow therefore puts these files in view first and asks for grading sign-off afterward. It calls such files artifacts.